**Who sent the most Claude requests in September? I need people, service accounts and keys in one list.**

Group by `actor` and order by `requests` on the usage endpoint of the Usage and Cost Analytics API (beta). The `actor` dimension is whoever a request is attributed to: a user, a service account, a federated cloud identity, or the API key itself when none of those is behind the request. In the Python SDK:

```python
client = anthropic.Anthropic()

rows = client.beta.organization.analytics.usage.list(
    starting_at="2026-09-01T00:00:00Z",
    ending_at="2026-10-01T00:00:00Z",
    group_by=["actor"],
    order_by="requests",
    limit=25,
)

for row in rows:
    print(f"{row.group.actor}: {row.usage.requests}")
```

The busiest actors come first. Note that `limit=25` sets only the page size, since the SDK fetches the remaining pages as you read the results. Stop iterating after 25 rows if you want just the top 25.